**A stored position that outlived its fallback entry**

Suppose an app saved which Claude fallback entry a conversation had reached, then a release cut the list of fallback models from three entries to one. Restoring the saved value and using that state with the shorter list raises an error. The reason is that the value is a position in the list. It's the index held by `BetaFallbackState`, the state object of the beta client-side refusal fallback middleware in the Python, TypeScript, C#, Go, Java, PHP, and Ruby SDKs.